`created_at` is a read-only String on each item of the `anthropic_beta_claude_tag_slack_channels` data source in the Anthropic Terraform provider. It records the time the Claude Tag Slack channel was set up, by whichever route that happened. Its stability is tied to the channel's identifier: `created_at` does not change for as long as the channel's `id`, the value starting with `slch_`, does not change.

```hcl
data "anthropic_beta_claude_tag_slack_channels" "example" {
  slack_workspace_id = "T0123ABCD"
}

output "created" {
  value = data.anthropic_beta_claude_tag_slack_channels.example.items[*].created_at
}
```